A developer of a recipe-book generator wants her admin dashboard to preview the chapter Claude was halfway through writing when a non-streaming reply hit its limit. She looks in `content` and finds only finished blocks.

With Resumable Messages, the Claude API beta (header `resumption-2026-10-08`) for pausing and resuming responses, the unfinished material is in `incomplete_content`. When a response stops at `max_tokens` or the server timeout, this list shows the incomplete block from its beginning. The item's type is the prefix `incomplete_` joined to the block's own type, so a half-written text block appears as `incomplete_text`.

Her dashboard also has to handle an empty list. A response that stops between two blocks has nothing half-finished, and `incomplete_content` then contains no items.